**Q: Which tools does the Grasshopper Bank MCP server expose to Claude? Exact names, please.**

The Grasshopper Bank connector, an MCP server that connects Claude to a Grasshopper Bank customer's banking data, shows six tools on its Claude marketplace page:

- `accounts_list`
- `documents_list`
- `external_accounts_list`
- `products_list`
- `scheduled_transfers_list`
- `transactions_list`

All six names end in `_list`, and they refer to accounts, documents, external accounts, products, scheduled transfers and transactions. The marketplace page gives the tool names only, with no parameters. It describes the connector as something customers use through natural language, for tasks such as querying balances and retrieving transaction history.